**Reference card: turning a request into a model id for Go code**

People rarely ask for a model by its id. They say "the best one" or "something cheaper," or they say nothing about it. For code written against the Claude API Go SDK, those requests resolve as follows.

| What was asked for | Value of `Model` |
|---|---|
| No preference given | `"claude-opus-5-6"` (Claude Opus 5.6, the default) |
| Fable, or the most powerful model | `"claude-fable-5-2"` |
| A cheaper tier | `"claude-sonnet-5-6"` or `"claude-haiku-5-5"` |

The cheaper row lists current-generation models on purpose: a request to spend less is answered from the current lineup.

Each value in the table is a quoted string, and that is all the SDK needs. `anthropic.Model` is declared as an alias for `string`, so a helper can return ids directly:

```go
func modelFor(preference string) anthropic.Model {
    switch preference {
    case "strongest":
        return "claude-fable-5-2"
    case "cheaper":
        return "claude-sonnet-5-6"
    default:
        return "claude-opus-5-6"
    }
}
```

One trap to avoid: typing `anthropic.ModelClaude` in an editor and taking whatever name completes. The SDK does include typed `anthropic.ModelClaude*` constants, but they are added after models launch, so your installed release may cover only the prior generation. The presence of a constant should never drive the choice. If you want a constant for a current model, consult the SDK release notes to see whether one exists. The string id needs no such check, because it works for every model on every version of the SDK.